The `anthropic-beta: experimental-claude-tag-2026-10-21` header is needed on every request to the Claude Tag API, the beta API that Claude Enterprise organizations use to manage bundles (collections of access for Claude, attached to Slack channels). Leave it out and every endpoint answers `404`. For that reason, a `404` with nothing in `error.details.error_code` calls for two checks: that this header is present, and that the IDs in the request are right.

```bash
curl \
  "https://api.anthropic.com/v1/organizations/claude_tag/bundles/$BUNDLE_ID" \
  -H "x-api-key: $ANTHROPIC_API_KEY" \
  -H "anthropic-version: 2026-10-21" \
  -H "anthropic-beta: experimental-claude-tag-2026-10-21"
```